Deciding which variances deserve investigation and a written explanation depends on four considerations. One is the level of variance that would change a management decision. Another is volatility, since a jumpy line item may need a higher bar to avoid noise. A third is size, with larger line items warranting lower percentages. The last is financial statement materiality, typically 1-5% of a key benchmark like revenue, total assets or net income. Anthropic's finance plugin lists these in its variance-analysis skill as the basis for setting materiality thresholds.